Work that calls for deep expertise can be done by a developer who specializes in something else, provided that developer uses Claude as a thinking partner. That is Anthropic's claim about agentic coding, in which AI agents take on complete development tasks instead of offering snippets, and Anthropic says it has immediate practical impact. In its claude.com article on the key benefits of moving to agentic coding, Anthropic names this benefit "democratized access to complex development capabilities."